`BetaAnalyticsPluginChatCoworkUnifiedMetrics` is an object in the beta organization Analytics API of the Claude platform. It reports a plugin's use in Cowork sessions that were recorded while members had Chat and Cowork unified turned on. Chat and Cowork unified is the name for Cowork's features inside claude.ai chat, and its product value in the API is `chat_cowork_unified`.

```
BetaAnalyticsPluginChatCoworkUnifiedMetrics object
```